**View affected items** is a link on a plugin marketplace's page in **Organization settings** of a Claude Team or Enterprise organization. It appears after a failed sync, but only when that sync skipped plugins. Alongside it, the page gives the date of the failure and the reason for it. To reach the page, open the **Marketplaces** tab or page and select the marketplace.